**Multi-line output in the Claude Code status line**

Multi-line output lets a status line script fill more than one row of the status line, the customizable bar at the bottom of Claude Code, for a richer display. Each output statement creates its own row: `echo` in Bash, `print` in Python and `console.log` in Node.js. With its variables already read from the session JSON on stdin, this Bash fragment yields two rows:

```bash
echo "[$MODEL] 📁 ${DIR##*/}"
echo "${PCT}% | ${MINS}m ${SECS}s"
```